**We configured our Claude Enterprise policies during the pilot. Do they need another look now that far more people use it?**

Yes. Governance is something to revisit as Claude Enterprise usage grows, not a one-time setup task. Anthropic's administrator guide names three things to review: your data retention policies, your audit log cadences, and your project visibility defaults. It also recommends configuring usage guardrails so that you can manage consumption as the user base expands. The allowlist of approved connectors and extensions belongs to the same governance work, with new requests going through your standard IT governance process.